Hannah, a marketing manager, moved her personal Claude account into her agency's Enterprise organization some weeks ago. Her card statement now shows a fresh charge from Apple for Claude Pro, a plan she thought had ended with the move.

The charge comes from where she bought the plan. Migrating a personal Claude account to a Team or Enterprise organization doesn't cancel a Pro, Max, or Ultra subscription purchased through the Apple App Store. Apple doesn't allow third-party cancellation, so Anthropic can neither cancel nor refund it. Until the subscriber acts, Apple keeps charging, even after the personal account has closed.

To stop the billing, Hannah cancels the iOS subscription herself in her Apple ID settings. Any refund has to be requested from Apple as well.